**Before I write any code for removing Claude Tag channels: who gets access, what beta header applies, and what credential does the Python example expect?**

Access to the Claude Tag API is limited to Claude Enterprise organizations. The API is a beta feature, and its beta header is `experimental-claude-tag-2026-10-21`.

For the Python SDK removal sample, put the Enterprise Admin API key in the `ANTHROPIC_API_KEY` environment variable. That key is one of the Claude Tag API prerequisites. The sample passes no key in code:

```python
client = anthropic.Anthropic()

deleted = client.beta.organization.claude_tag.slack_channels.delete(
    "slch_011CZkZmRt4vNq8sHbYw2KdX"
)

print(deleted.slack_channel_id)
```

Running it removes the channel from Claude Tag for good, so check the `slch_` ID first.